A design engineer worries that matching inspection results to the parts list will erase which drawing revision was inspected. The Claude for Manufacturing plugin's `data-consolidate` skill keeps it. Rung 5, the last and most aggressive step of its normalization ladder for making identifiers comparable, strips the revision suffix so that `4471-B` matches `4471-B Rev 2`. The reasoning is that a revision is extra information, not a different part. When this rung fires, the stripped revision goes into its own column, and the report states that revision data existed on one side only. The skill's join-keys reference puts it this way: "Stripping it to make the join work is correct; losing it is not." Revision data is preserved and never discarded.